Tomasz built an inventory server for a bike shop on the Model Context Protocol (MCP). Each time his stock-check tool runs, it sends a small HTML panel back inside the tool result. He finds this easy to write and wonders why the standard didn't adopt it.

His pattern is called embedded resources, and it was MCP-UI's approach when SEP-1865 (MCP Apps, created 2025-11-21, Final) was written. The SEP considered it and acknowledged that it is more convenient for server development. It was deferred, not rejected, for two reasons: gaps in performance optimization, and challenges in the UI review process.

To follow the MCP Apps design, Tomasz predeclares the panel as a `ui://` resource and has the tool reference it via metadata, so that tool results carry data and the template stands apart. Later protocol changes appear in the current specification, not in the SEP.